A TypeScript developer at a courier company has sketched a `while` loop on a whiteboard: send Claude a screenshot of the dispatch program, read its action, ask a dispatcher whether to allow it, perform it, repeat. Before coding it, she wonders how much already exists.

The computer toolset in the Claude SDKs handles that cycle. It is a class in the Python and TypeScript SDKs, in beta, for `computer_toolset_20260801`, the version of the computer use tool that gives Claude 17 member tools such as `screenshot`, `left_click` and `type`. The SDK runs the loop, and it also runs the approval callback that the developer passes, which is where the dispatcher's decision belongs.

What she supplies is that callback and a driver for the desktop where the actions run. She can start from a partner's driver or write her own in Python or TypeScript.